Athena Intelligence, a startup that builds an AI workspace and autonomous agent on Claude, deploys production enterprise workflows in 4–8 weeks, as reported in Anthropic's case study on the company. The case study compares this with an industry standard of 6–12 months for traditional enterprise AI deployments to go live. It also reports that Athena, with Claude, compresses multi-step analyst workflows from days to hours.